Anyone wanting further details about csharp-ls, the C# language server installed with `dotnet tool install --global csharp-ls` or on macOS with `brew install csharp-ls`, can go to the GitHub repository razzmatazz/csharp-language-server. Note that the repository's name differs from the package name. The pointer to it appears in the README of csharp-lsp, the Claude Code plugin in Anthropic's claude-plugins-official repository.